**I assumed the `source` object only needs `type` and `data` when I embed a document for Claude citations. Is the `media_type` key in these snippets just decoration?**

It's part of the shape. Both inline `source` forms of a Claude API `document` block carry a `media_type` together with `data`, and the value matches the kind of content. In Python, the two look like this:

```python
text_source = {
    "type": "text",
    "media_type": "text/plain",
    "data": "The grass is green. The sky is blue.",
}

pdf_source = {
    "type": "base64",
    "media_type": "application/pdf",
    "data": pdf_base64,
}
```

Plain text pairs `"text"` with `text/plain` and puts the raw string in `data`. An embedded PDF pairs `"base64"` with `application/pdf`, and its `data` is the base64-encoded file, held here in the variable `pdf_base64`.